# Incident review: two days of stale EFS statuses

**Summary.** Our company offers Enterprise Frontier Safeguards (EFS) to its customers through Claude Platform. For two days our dashboard showed outdated EFS statuses for several customers, and neither of our update paths caught the problem.

**Background.** Claude Platform reports a customer's EFS status through a field and an event. The `programs.efs` field on the customer's user profile holds the status itself. The `user_profile.program_status_updated` webhook event is a notice that the status might be different now.

**What happened.** An engineer disabled our webhook endpoint during a migration and re-enabled it two days later. Changes made while an endpoint is disabled produce no event, so nothing reached our handler about that period.

**Why the nightly job missed it.** The job had two defects.

1. It chose customers to refresh by looking for a newer `updated_at` on the user profile. An EFS status change doesn't always move that timestamp, so the affected customers were never selected.
2. For the customers it did select, it read `programs.efs` from the list of user profiles. List results return that field as `null`, which our Python code saw as `None` and skipped without logging.

**Fixes.** The job now walks every customer we have marked for EFS, ignores `updated_at` when choosing whom to check, and retrieves each profile individually:

```http
GET /v1/user_profiles/{id}
```

**Remaining exposure.** A disabled endpoint is one of several delivery gaps. A change that occurs before an endpoint is registered also goes unreported, and so does a change whose final delivery retry fails. The scheduled job stays in place permanently to cover those cases.